**Update Deployment on Claude Platform on AWS: complete curl call**

Update Deployment, the beta Managed Agents endpoint for editing a deployment, is called on Claude Platform on AWS as shown below. The command combines a regional hostname, three shared headers, SigV4 signing with an AWS key pair, a session token header and a workspace header. Its body sets a cron schedule, which replaces any existing schedule in full.

```bash
curl https://aws-external-anthropic.$AWS_REGION.api.aws/v1/deployments/$DEPLOYMENT_ID \
    -H 'Content-Type: application/json' \
    -H 'anthropic-version: 2026-10-21' \
    -H 'anthropic-beta: managed-agents-2026-04-01' \
    --aws-sigv4 "aws:amz:$AWS_REGION:aws-external-anthropic" \
    --user "$AWS_ACCESS_KEY_ID:$AWS_SECRET_ACCESS_KEY" \
    -H "x-amz-security-token: $AWS_SESSION_TOKEN" \
    -H "anthropic-workspace-id: $ANTHROPIC_AWS_WORKSPACE_ID" \
    -d '{
          "schedule": {
            "expression": "0 9 * * 1-5",
            "timezone": "America/Los_Angeles",
            "type": "cron"
          }
        }'
```